**Web search in Claude Tag channels**

Web search in Claude Tag is Anthropic's built-in web search tool. It runs on Anthropic's servers and is not code executing in the channel's sandbox, the isolated environment built for each thread. A search request travels to Anthropic by the same route as the session's model traffic, and the searching happens server-side. As a result, Claude can search from a Slack channel with no Domains entry, and the rules of Agent Proxy, the sandbox's network boundary, don't apply to the search.